**`Client` in the Python MCP SDK**

`Client` is the one object that a Python program uses to talk to a Model Context Protocol (MCP) server. It is imported from the `mcp` package. Both of the core tool operations are methods on it: listing the tools that the server offers, and calling one of them. With a connected instance stored in `self.client`, listing looks like this:

```python
response = await self.client.list_tools()
```

The "Build an MCP client" tutorial uses `Client` with the Python MCP SDK 2.4.0 or higher.